**Forum answer: can agent changes wait until after the rollback?**

> We run self-hosted Claude Managed Agents 0.20.0 and plan to redeploy our previous release tonight. One agent uses `multiagent_20261001`, another has an advisor, and some sessions use async tools. Can we roll back first and tidy up tomorrow?

Do the tidying first. All three changes are made while 0.20.0 is still running.

For the multiagent agent, an older release either refuses its sessions or drops its subagents as long as the `multiagent` type is `multiagent_20261001`. The right edit depends on the agent. If it has subagents, switch the type to `coordinator`. If it has none, take `multiagent` out of the agent altogether.

For the advisor, remove the session advisor from the agent. Check your other agents too, because the old release can't start a session for any agent that still has one.

For async tools, the unit of work is the session rather than the agent. Turns of those sessions can fail on the old release, so let each one run to completion and then archive it.

You should also tell your users to expect downtime. A redeploy of the old release is an outage whether you run Kubernetes or Docker Compose. It opens with these actions, in this order:

1. Stop your clients.
2. Let running sessions finish if they can.
3. Stop any workers that you started yourself.

The platform-specific swap of the new release for the old one comes after those three actions.